The Certificate Maker plugin for Claude, which turns a list of names into certificates to print, includes two components. One is Pagespool for CairoSVG, which connects to api.pagespool.com. The other is named certificate-maker and is described as being for use when someone wants a certificate, an award or a diploma to print.